Claiming a work item and processing it are separate jobs in a webhook-triggered self-hosted worker for Claude Managed Agents (beta). The handler does the claiming as it drains the queue. Processing means fetching skills, executing the tool calls, and sending results back, and the SDK bundles those steps into one call that returns when they are finished. Python developers call it as `handle_item()`, TypeScript developers as `handleItem()`, and Go developers as `HandleItem()`, once per claimed item.

```python
worker = client.beta.environments.work.worker(workdir="/workspace")
await worker.handle_item(
    work_id=work.id,
    environment_id=environment_id,
    session_id=work.data.id,
    environment_key=environment_key,
    work_secret=work.secret,
)
```